Auto mode in Claude Code uses classifiers to review higher-risk actions. It blocks the ones the classifiers identify as dangerous, so that Claude can find a safer approach. Anthropic's guide "Building always-on agents" lists auto mode among the permission components for always-on agents, which should be able to work without constant user input. The guide adds a limit: user review is still necessary for the most important decisions.